# Listing tunnels in the Claude API

The Claude API's Tunnels API has a read endpoint named List Tunnels, called as `GET /v1/tunnels`. The whole Tunnels API is in research preview, which has two practical consequences. Every request needs the header `anthropic-beta: mcp-tunnels-2026-06-22`, and the API may change without a deprecation period, so an integration cannot count on a phase-out window before behavior shifts.

A successful call returns a JSON object with two top-level fields. The first, `data`, is an array of `BetaTunnel` objects, each describing one tunnel. The second, `next_page`, is a pagination cursor: a string that points to the following page of results, or null once nothing is left to fetch.

Entries in `data` are sorted by creation time with the newest first, that is, by `created_at` descending. The most recently created tunnel among the results therefore sits at the top of the first page.

The sample 200 response below uses placeholder values:

```json
{
  "data": [
    {
      "id": "id",
      "archived_at": "2019-12-27T18:11:19.117Z",
      "created_at": "2019-12-27T18:11:19.117Z",
      "display_name": "display_name",
      "domain": "domain",
      "type": "tunnel"
    }
  ],
  "next_page": "next_page"
}
```

Six fields appear on the tunnel object in this sample: `id`, `archived_at`, `created_at`, `display_name`, `domain` and `type`. The value shown for `type` is `"tunnel"`.